**Claude quit mid-sentence and the response says `max_tokens`. Did the model decide it was done?**

*I'm new to the Claude API. I asked for a long piece of writing, got most of it, and it trails off. I assumed Claude thought it had finished.*

Claude had not finished. A `stop_reason` of `max_tokens` tells you that sampling ended because the output reached the `max_tokens` limit in your own request, so the text can be cut partway through whatever you asked for. In the Anthropic Python SDK, where `message` is the object returned by `client.messages.create(...)`, the check is one line:

```python
print(message.stop_reason)
# max_tokens
```

Treat such a reply as possibly incomplete. The current models (Claude Opus 5.5, Claude Sonnet 5.5, Claude Fable 5.1 and Claude Haiku 5.5) accept `max_tokens` values up to 128K output tokens, so a higher limit usually covers the whole answer.